# Decision guide: four Claude features that depend on the platform

Core Messages API features run on every Claude platform, but server-side `fallbacks`, fast mode, cache diagnostics and task budgets do not. "Unconfirmed" in the table means not verified either way.

| Feature | Claude API | Claude Platform on AWS | Amazon Bedrock | Vertex AI | Microsoft Foundry |
|---|---|---|---|---|---|
| Server-side `fallbacks` | beta | unconfirmed | No | No | No |
| Fast mode | Yes | No | No | Yes | Yes |
| Cache diagnostics | GA | unconfirmed | No | No | unconfirmed |
| Task budgets | beta | beta | No | beta | beta |

**If you need all four,** the first-party Claude API is the only one of these five platforms with a confirmed entry in each row. Amazon Bedrock has none of them.

**If you want server-side `fallbacks`,** choose the beta by the form of the value. `"default"` requires `server-side-fallback-2026-07-01`. An array works with that beta or with `server-side-fallback-2026-06-01`. On Claude Platform on AWS, use the SDK middleware in its place.

**If fast mode decides the choice,** check the model as well as the platform. Vertex AI offers it on Claude Fable 5.2 and Claude Mythos 5.2 only, with Claude Opus 5.6 added if the Fast Mode docs page lists it for Vertex. On any platform, treat Claude Opus 5.6 as lacking fast mode unless that page lists it.

**If you want cache diagnostics,** include the `diagnostics` object in a Claude API request to opt in. No beta header is involved. The feature's docs page names neither Claude Platform on AWS nor Foundry, so run a test there before depending on it.

**If you want task budgets,** send the beta header `task-budgets-2026-03-13` on any of the four platforms that support them.